`xhigh` and `max` are the two Claude effort levels above `high`, and Apple's Foundation Models framework has no named reasoning level for either one. Claude for Foundation Models (a beta Swift package) gives two routes to them. A custom reasoning level, `.custom("xhigh")` or `.custom("max")`, maps directly to the Claude effort for one request. `fixedEffort:` pins a level for all requests. Either way, use only a level that the model accepts. In this example `auth` holds your credential.

```swift
ClaudeLanguageModel(name: .opus5_5, auth: auth, fixedEffort: .xhigh)
```